**Q: I left one Bedrock upstream out of `upstream_model:` for a built-in Claude model, expecting the Claude apps gateway to skip it. It still got tried. Did I misconfigure something?**

The map doesn't act as a filter here. On an upstream with no `models` or `groups` list, the gateway tries built-in Claude models in order, and where the `upstream_model:` map has no entry for that upstream, it uses the provider's default ID. For a built-in model that the provider has a default ID for, the map decides which ID an upstream receives, not whether it is tried.

Skipping by omission applies to custom model IDs. To restrict this upstream, give it a `models` list in `gateway.yaml`, so that it is tried only for those models.